With the quarter about to start, an account executive named Delphine has a short list of target companies and an outreach campaign waiting for contacts. She worries about two things: adding the same person twice, and not knowing who went into the campaign.

One-shot sequence loading, a skill in the Apollo plugin for Claude Code and Cowork, handles the job from a single request. Apollo finds the contacts, enriches them with further details, deduplicates them and bulk-loads them into the user's outreach sequence.

Deduplication speaks to Delphine's first worry. For the second, the skill provides a full enrollment summary both before and after enrollment. The plugin's marketplace listing illustrates the request this way: "Find and enroll decision-makers at my top 10 target accounts into my Q1 outbound sequence."